# Porting guide: moving a URL policy between Python and TypeScript

The browser toolset is in beta in both SDKs. A URL policy is the function that the SDK calls before your driver's `navigate`, and `MyBrowser` here is a driver class that you write.

| | Python | TypeScript |
|---|---|---|
| Attach | `MyBrowser(backend, url_policy=url_policy)` | `new MyBrowser(backend, { urlPolicy })` |
| `ToolError` from | `anthropic.tools` | `@anthropic-ai/sdk/helpers/beta/toolsets` |
| `BetaURLContext` from | `anthropic.tools.browser` | `@anthropic-ai/sdk/helpers/beta/toolsets` |
| Refuse all URL navigation | `url_policy=None` | `urlPolicy: null` |
| No checks at all | omit the option | omit it, or pass `undefined` |
| Parser | `urlsplit` | `URL.parse` |

**Port empty values carefully.** Translating `None` to `undefined` flips the behavior. `None` and `null` block each `navigate` to a URL, so that a blank configuration value can't accidentally switch checking off. An unset option leaves every URL unchecked by the SDK, and the API doesn't filter the URLs Claude opens.

**Keep the parsing faithful to the browser.** Avoid plain string splits. Both versions of the example check turn `\` into `/` first, because browsers read it that way in web URLs. Python refuses whatever raises `ValueError`:

```python
ALLOWED_HOSTS = ("example.com", "iana.org")
SCHEME_PREFIX = re.compile(r"[a-z][a-z0-9+.-]*:", re.IGNORECASE)


def is_allowed(url: str) -> bool:
    if url.lower() == "about:blank":
        return True
    with_scheme = url if SCHEME_PREFIX.match(url) else f"https://{url}"
    try:
        parts = urlsplit(with_scheme.replace("\\", "/"))
    except ValueError:
        return False
    host = parts.hostname or ""
    listed = any(host == name or host.endswith(f".{name}") for name in ALLOWED_HOSTS)
    return parts.scheme in ("http", "https") and listed
```

This function and its TypeScript twin `isAllowed()` pass `about:blank` in any letter case, plus the two hosts and their subdomains over `http` and `https`. A host qualifies when it equals a listed name or ends with a dot and that name. Neither version is production grade.